A junior buyer sees a new finding that names one of his vendors as the cause of a defect. He assumes that someone raised it for a reason and wonders whether he can start asking other vendors for quotes today.

The claude-for-manufacturing plugin answers this through its supplier-caused flag contract, the handoff from the `root-cause-capa` skill to the `supplier-quote-request` skill. One field, `approval_state`, gates the whole payload. When it reads `draft`, the flag is a finding to review and nothing more. Only `approval_state: approved` starts a sourcing action. The consumer must never infer approval from the fact that a flag exists, since a human owner has to confirm the determination before it is acted on. The buyer should read that field first: if it says `draft`, the finding waits for review, and the quote requests wait with it.